**Q: I don't pay for Claude, so I assume sending files to connected apps is off limits for me. True?**

Not quite. The Free plan does get Claude's connector file transfers, with two qualifications. First, on the Free plan they work in chats only. Second, the changelog entry that announced them, "Transfer files with connectors", said they were still rolling out on that plan, so at the time of the announcement the rollout to Free users was not finished. The feature lets you ask Claude to send a file to a connected app or save a file the app offers, and it works with directory connectors whose developers have added file support.